To have a Claude agent's history summarized at 200,000 input tokens with a prompt of your own, the Messages API request needs two values: a threshold and an instruction string. The Claude Cookbook's Python agentic search harness of June 25, 2026 puts the threshold in `trigger` and the prompt in `instructions`. Both belong to an edit of type `compact_20260112`, which is server-side compaction, passed in `context_management` together with the `compact-2026-01-12` beta.

```python
COMPACTION_TRIGGER = 200_000

# COMPACT_INSTRUCTIONS is the custom summarization prompt string
request["context_management"] = {
    "edits": [{
        "type": "compact_20260112",
        "trigger": {"type": "input_tokens", "value": COMPACTION_TRIGGER},
        "instructions": COMPACT_INSTRUCTIONS,
    }]
}
```